Sometimes the activity of one RBAC (role-based access control) group matters more than organization totals. A Claude Enterprise organization with a `read:analytics` API key can narrow its daily summaries to one group, or to members of any of several groups by sending the filter more than once, with a ceiling of 100 entries. No dimension other than the group id is accepted. The syntax is `filter[]=rbac_group_id:{id}`, a `dimension:value` pair on the Claude API's beta Get Activity Summaries endpoint, `GET /v1/organizations/analytics/summaries`.